To sound personal, a bike-share support bot fills three blanks at the top of Claude's standing instructions before each request: the day, the rider's name and whether the rider is renting or returning. The long policy text beneath is never reused between requests.

Those standing instructions are the Claude API `system` prompt, which sits at the front of the cached prefix. Prompt caching reuses work only up to the first changed byte, so interpolating strings like "current date: X", "mode: Y" or "user name: Z" there invalidates everything downstream, including the conversation history. The system prompt should stay frozen, with the changing details moved into `messages`:

```json
"system": [{"type": "text", "text": "<support policy>", "cache_control": {"type": "ephemeral"}}],
"messages": [
  {"role": "user", "content": "Rider: Ana. Mode: returning. The dock won't lock."}
]
```

The `cache_control` marker caches the policy text, which now stays byte-identical.